Out of the box, a Claude Admin API script that holds only a key can't change a member's role, turn the Compliance API on or off, or create an external key in a Claude Console organization. Those requests are sensitive actions, and the block covers every key type: Console Admin API keys, personal keys, and service account keys. An admin can relax it, at the cost of giving a leaked key's finder the same abilities. The setting that does so is **Allow API keys to perform sensitive actions**, known as the exception for API keys.